Organizing by cost center is the output instruction in Claude Academy's headcount reconciliation prompt for Claude Cowork, which asks Claude to "write the reconciliation by cost center to the close folder." The result rolls up the same way budget owners are accountable, so it is ready to forward to them.